Anthropic's best models for knowledge work are, by Anthropic's account, what powers the latest capabilities added to one of its apps since that app's research preview. The company made this claim in announcing a webinar scheduled for Dec 17, 2026, where the capabilities were to be shown. The app in question is Claude Duet, where Claude serves as a proactive agent for work.